An infrastructure lead, Hannah, wants the model-provider token on her team's Linux host to become useless soon after a developer walks away. She assumes that stopping Claude after a short time with no connection settles it.

It doesn't. In Claude Desktop SSH remote sessions, the Claude Code engine runs on the host and keeps any credential that Claude Desktop passed to it. The time limit for no connection stops the remote server (Claude Desktop's process on the host) and its engines, but it isn't a security boundary, because a program that runs under the SSH user's account can outlast it. A copied credential also keeps working after the engine ends, until it expires or is revoked at the provider or gateway. To bound how long the credential on the host is useful, Hannah should choose a credential that expires, such as a token from a credential helper rather than a static key.